**`tool_use.input` on replay**

`tool_use.input` holds the arguments of a tool call in a Claude API assistant turn. When that turn is replayed on a model with preserved thinking, such as Claude Fable 5.2, the input is echoed exactly as the API produced it, and text blocks go back untrimmed; otherwise later `thinking` blocks may no longer match. Normalization for execution works on a separate copy. In this Python sketch, `tool_use` is the received block as a dict and `normalize` is application code:

```python
import copy

args = normalize(copy.deepcopy(tool_use["input"]))  # for execution only
# tool_use itself is replayed unchanged
```